**Q: During peak hours, who goes first on self-hosted Claude Managed Agents: people chatting with agents, or the scheduled jobs?**

People's messages go first. When every server is busy, a run of a scheduled deployment (an agent set to run at fixed times) waits up to 30 minutes, and then it starts.

Due times that pass during the wait don't pile up. If a schedule comes due several times while its run is waiting, it runs once, so a frequent schedule can produce fewer runs than you expect during a busy stretch.

If busy servers delay your runs often, add a server or raise `scheduler.max_concurrent_turns`.